**Q: To point the `ant` CLI at Claude Models on Google Cloud (Anthropic managed), do I just run `ant auth login` like I always have?**

`ant auth login` doesn't apply to this platform. Anthropic operates the service, but you reach it with Google credentials, so sign in through gcloud. Then give `ant` (1.43.0 or later) your Google Cloud project ID and Anthropic workspace ID:

```bash
gcloud auth application-default login
export ANTHROPIC_GOOGLE_CLOUD_PROJECT=my-project
export ANTHROPIC_GOOGLE_CLOUD_WORKSPACE_ID=wrkspc_...
ant auth status
```

If you prefer flags to environment variables, pass `--google-cloud-project` and `--google-cloud-workspace-id`. The final command should report `Google Cloud` as the active credential.